**Q: Reviewing a teammate's Claude Managed Agents design. They removed approvals on the transfer tool because "the system prompt forbids paying." Acceptable?**

Ask them to restore the approvals. Anthropic's "Payments, account numbers, and financial records" block, the system prompt text that tells Claude to prepare payment requests and leave the release to a person, only guides the model. It has no power to stop a tool call. Every call to a tool that can move money should be approved by a person, and that applies on Claude Managed Agents just as it does in any other setup.

Check one more thing in the review: whether the block was tested on the team's own tasks. Adding it can change how Claude handles ordinary work, so run your real workloads with it in place.